A builder whose web app restricts end customers but whose API applies no such restriction has a second way into Claude that skips the limit. That situation can leave the offering promptable, even though the builder intended it to be non-promptable, meaning limited by restrictions the product itself enforces. Any path that bypasses the limit raises the same concern, not only an API. Looking for these paths is the guardrail Anthropic names "Check for workarounds."